A tool result reading `Permission to use {tool_name} has been denied.` and carrying `is_error` as `true` is what an agent receives in Claude Managed Agents (beta) when a call is refused as high-risk. The refusal does not stop the session, which keeps running. It also cannot be overridden from your client. This behavior belongs to the `auto` permission policy, under which the server evaluates each call before it runs.